**One retry after a transient server fault**

A transient server fault that stops a review session from starting leads to a single automatic retry, and the check run reports that retry. Separately, if the model remains unable to analyze a change on the automatic retry, the check run explains that another automatic review will not start. Both behaviors were reported on October 26, 2026, under Claude Code version 2.1.311, as improvements to Code Review.